**Q: How can I tell whether my installed `ant` is recent enough for an `org:admin` sign-in? Is there a minimum version to look for?**

The requirement is the latest version of the `ant` CLI, so the check is a comparison with the newest release. Print yours:

```bash
ant --version
```

Compare that output with the most recent release on the CLI's GitHub releases page, https://github.com/anthropics/anthropic-cli/releases. If yours is behind, install the latest version before you sign in to your Claude Console organization with the `org:admin` scope.

Three install methods are available: a curl script for macOS, Linux and WSL (Windows Subsystem for Linux), Homebrew for macOS, and `go install` for building from source.